Chat and Cowork unified, the Enterprise admin setting for the new unified Claude experience, can't be turned on by admins of organizations that have zero data retention (ZDR), the HIPAA-ready configuration, or customer-managed encryption keys (CMEK). The experience isn't available to them, and they keep using chat and Cowork as they do today. HIPAA support is expected after general availability, and CMEK support is planned for a later release.